Mei is building a dashboard whose MCP client keeps several live feeds of server updates open at once. Updates arrive correctly, but her code cannot work out which panel each one belongs to, so she has been guessing from the content.

The Model Context Protocol (MCP) specification 2026-07-28 removes the guesswork. A client subscribes with a `subscriptions/listen` request, a long-lived request whose response is an open stream of notifications (one-way messages that carry no ID). On notifications delivered through such a stream, the server must include `io.modelcontextprotocol/subscriptionId` in `_meta`, the metadata field. The client uses it to correlate each notification with the subscription request that originated it.

Mei routes each incoming notification to a panel by reading that key. A server that omits the key on these notifications does not meet the specification.